A failed check against a checkpoint you saved earlier is what results when a committed Access Transparency event has been deleted from the log, when one has been rewritten there, or when the history now served differs from the one served before. A checkpoint here is Anthropic's signed commitment to all entries at a given time. Inserting an event into already verified history is not possible either. These guarantees follow from the append-only design of the organization's transparency log, in beta on the Compliance API.